SlidesGPT is a Claude marketplace plugin that generates presentations with AI, and its listing names several features for shaping them. The listing says a user can generate a structure and outline for a presentation, choose layouts and themes, and refine slide content in a chat-based conversation. These features address how a presentation is organized, how it looks and what its slides say.